**Claude Cowork works on phones too, right? Not just the desktop?**

That's right. Claude Cowork, Anthropic's product for handing Claude tasks to carry out across your files and tools, runs on web, desktop and mobile. Anthropic describes it as the same Claude wherever you work, so switching devices doesn't mean switching to a different assistant. In practice, a task can move with you: you might set it going on the computer at your desk and then pick it up later on your phone. All three surfaces, web, desktop and mobile, are ways into the same Cowork.